**Q: Before I try `/productivity:update --comprehensive`, what exactly does it look at? For email, I heard it's sent messages it searches. True?**

True. In comprehensive mode, the productivity plugin's `update` skill (anthropics/knowledge-work-plugins) adds a step that scans recent activity, gathering data from whichever MCP sources are available. It tells Claude to cover four areas:

- **Chat:** search recent messages and read active channels.
- **Email:** search sent messages.
- **Documents:** list recently touched docs.
- **Calendar:** list recent and upcoming events.

This scan comes on top of everything the default mode does. Its results are used to flag missed todos and to suggest new memories.